Invention content is not to be summarized, quoted, or referenced outside privileged channels, and the confidentiality marking recorded in a matter's `matter.md` file is to be respected. Clean-team and heightened confidentiality are levels for which invention disclosures are especially common candidates at the time a matter opens. Claude receives these instructions from the `invention-intake` skill, part of the ip-legal plugin in Anthropic's claude-for-legal repository.